**A piped Claude Code install that fails over organization settings**

An install run from a pipe fails, reporting `Raw mode is not supported`, when Claude Code waits at startup for server-managed settings and shows the security approval dialog mid-command. Waiting happens, for example, with `forceRemoteSettingsRefresh` set or on a Claude apps gateway deployment. Without that wait, the prompt is deferred to the user's next interactive session and the last-approved settings are used for the command. This deferral applies from v2.1.246, as earlier versions attempted the dialog anyway, and it covers `claude update` as well as `claude install`.